**SEP-2260 and the options it set aside**

SEP-2260 is a Standards Track proposal for the Model Context Protocol (MCP), created on 2026-02-16 and now at Final status. It requires that three server-to-client request types, `roots/list`, `sampling/createMessage` and `elicitation/create`, be associated with an originating client request such as `tools/call`, `resources/read` or `prompts/get`. The server's `ping` is excepted. Its authors weighed three other approaches and rejected each: soft deprecation, keeping the current ambiguity, and creating a capability flag. As a Final proposal it records the design as accepted, so the current MCP specification remains the authority on requirements.